The portfolio-rebalance-review skill in Anthropic's Claude for Financial Advisors plugin treats its rebalance rationale memo as a books-and-records item. Claude never appears in the output file in the first person. Anything the advisor shares with a client is to be run through /compliance. The skill also treats client portfolio and account data as confidential, so the file includes only what the review needs.